**Q: I work almost entirely in Claude Code in my terminal and can't find any way to trigger my limit reset there. Is the reset just for the chat apps?**

The button is only in the apps for now, but the restored usage reaches Claude Code too. "Reset for free" isn't currently available in Claude Code in the terminal or IDE. To use a Claude limit reset, an occasional offer for eligible plans, open Claude in a browser, Claude Desktop, or the mobile apps, go to Settings > Usage, click "Reset for free" under **Limit resets**, and confirm. Usage limits are shared across your Claude account, so whatever usage the reset restores also applies when you return to Claude Code.